**Q: What does the math-proof siege skill do when the select judge leaves no r3_verify.md?**

The orchestrating session creates DIR/r3_verify.md (DIR is the run directory) with the shell, without retyping anything. It concatenates a fixed instruction, a blank line, the line `## The draft proof`, another blank line, and the file DIR/proof.md. The instruction to the checking worker reads:

> The document below is a draft proof. Check the argument step by step: for every inequality, interchange, cited result, and 'it follows that', ask whether it actually follows as written. List every error or gap in order of severity, and say explicitly whether the main claim is proved.

The resulting file runs as the verify query in the commit wave that follows select.